Inconsistent results across the chats in a Claude project are what vague guidance produces. The remedy is to state exactly what Claude should do, as in "First consider a blog structure that will entice this audience, then write the draft." Such directions are entered in the panel opened with "Add" or "+" next to "Instructions," and they apply to every chat in the workspace. They are called project instructions, and writing them clearly is a best practice for projects.